Skills stored in a private GitHub repository need no special credential scheme in the Claude Managed Agents beta. The ordinary personal access token flow for mounting repositories covers them, provided the token can access the repository. It is supplied on the `github_repository` session resource as `authorization_token` in Python, `authorizationToken` in Java and PHP, or `AuthorizationToken` in C# and Go. A Python example:

```python
resources = [
    {
        "type": "github_repository",
        "url": "https://github.com/org/repo",
        "authorization_token": "ghp_your_github_token",
    },
]
```